**Q: My Zoom Video SDK headers for Linux are under `include/zoom_video_sdk`, so listing just `include` in CMake should cover everything, shouldn't it?**

One path is not enough. The Zoom plugin's `video-sdk/linux` skill, part of Anthropic's knowledge-work-plugins repository, marks it critical to put both `include` and `include/zoom_video_sdk` in `include_directories`. The reason is that the SDK's headers are nested and use relative includes for the `helpers/` folder, where the feature-specific interfaces live. The skill's CMake template lists both paths, followed by the GLib include directories:

```cmake
include_directories(
    ${CMAKE_SOURCE_DIR}/include
    ${CMAKE_SOURCE_DIR}/include/zoom_video_sdk  # For helpers/ relative includes
    ${GLIB_INCLUDE_DIRS}
)
```